Picture an organization that switches Anthropic's Compliance API off on Monday and back on on Thursday. What was recorded up to Monday survives, because turning the API off deletes no earlier events. What happened between Monday and Thursday was never recorded and can't be recovered. From Thursday onward, recording runs again. The record with this gap is the Activity Feed, the Compliance API's stream of organization-wide activity events. Access Transparency events of an enrolled organization are the exception, since they're recorded throughout.